**Plugins from my claude.ai account are showing up in Claude Code. How do I get rid of one?**

Turn the plugin off on claude.ai. That is how you remove a plugin synced from your claude.ai account.

Synced plugins are listed on the **Installed** tab of the `/plugin` panel in terminal sessions on Claude Code v2.1.273 or later. What you can do with them splits across two places:

- **Enabling or disabling** happens on the **Installed** tab, unless your organization marked the plugin as required.
- **Removing** happens on claude.ai, by turning the plugin off there.

If you only want the plugin switched off in Claude Code and your organization doesn't require it, disabling it on the **Installed** tab does that.